For reuse or custom HTML import, the Email Template Design – Automations.app plugin can package email template work into a bundle. The Claude marketplace listing says that the package holds the HTML email templates along with plain text, token mappings, an asset inventory and instructions. The skill responsible for that packaging is `email-template-export`.